Last week Mei asked Claude in a chat for a small interactive page that tracks her team's release checklist. Today she is programming in a Code session and wants to update that page without going back to the chat.

The page is a live artifact: an interactive page that Claude saves on the device. In Claude Desktop on third-party (3P), version 20.10192.0 or later, Claude can make and change live artifacts in Code sessions that run on the user's computer, and that includes live artifacts that a chat or task made. Mei can therefore ask for the update in her local session.

In **Manual** mode she should expect a prompt. Claude asks before it makes a live artifact in a Code session, and before it first changes one that it hasn't saved in that session, as with her checklist.